**One schema field, more than one type, in Ruby**

A value may legitimately arrive in two forms, such as 42 or "42", or a flight origin given as "JFK" or as a full Airport object. The Anthropic Ruby SDK expresses this in `Anthropic::BaseModel` schemas by listing the alternatives in `Anthropic::UnionOf[...]`. The same construct can make a type that permits `nil`: add `NilClass` to the list, so a string-or-nil type becomes `Anthropic::UnionOf[String, NilClass]`.

```ruby
class Airport < Anthropic::BaseModel
  required :code, String
  required :name, String
end

class FlightSearch < Anthropic::BaseModel
  required :origin, Anthropic::UnionOf[String, Airport]
  required :value, Anthropic::UnionOf[Integer, String]
end
```